**Q: What sections does job-post-builder put in a job post, and in what order?**

The job-post-builder skill in Anthropic's Small Business plugin follows a reference file, the Job Post Structure Guide, that recommends seven sections in this order:

1. Opening Hook
2. About the Company
3. About the Role
4. What You'll Do
5. What We're Looking For
6. Compensation + Benefits
7. How to Apply

The sixth section is conditional. Compensation + Benefits appears only if the user has provided compensation details, so a post written without that information has six sections and goes from What We're Looking For straight to How to Apply.